`model` is a managed setting for Claude Code in Claude Desktop. It holds a model ID, and new local sessions, the Code tab sessions that run on the user's own computer, start with that model. Like other managed settings, it overrides project and user settings. The managed `env` key can't be used to choose the session's model in Desktop's local, SSH, WSL or Cowork sessions.